Before a quarterly meeting with investors, the founder of a furniture startup lists what she needs to review: who owes her money, what she owes, the bank movements, the main statements, tax filings, and anything edited lately. She asks whether one assistant can reach all of it.

Through the Pennylane connector, Claude has read-only access to these kinds of data in the Pennylane accounting platform, as far as the signed-in user can already see them:

- company context and fiscal years
- customers and suppliers
- customer and supplier invoices and payments
- bank transactions
- chart of accounts, journals and ledger entries
- trial balance, income statement and balance sheet
- VAT and corporate tax returns
- a 4-week change log

Every item on her list falls into one of these categories. For recent edits, she should remember that the change log covers 4 weeks.